**How to turn on Fast mode for Claude Fable 5.2**

Fast mode is a setting that makes Claude Fable 5.2 generate its output as much as 2.5 times faster. Anthropic announced its availability for this model on November 9, 2026. It can be switched on in two places: the Messages API and Claude Code.

**Before starting on a subscription plan**

Subscription use of Fast mode draws on usage credits. Members of a Team or Enterprise plan also depend on an Owner, who must turn the feature on first. If that has not happened yet, asking the Owner is the first step.

**Through the Messages API**

A developer sets speed to "fast" on the Messages API request:

```
speed: "fast"
```

**In Claude Code**

1. Confirm that the installed version is Claude Code 2.1.321 or later, since that is the version requirement for Fast mode with Fable 5.2.
2. Make sure that Fable 5.2 is the model in use.
3. Run the command:

```
/fast
```

The two routes differ in form. The API route is a value set on a request, while the Claude Code route is a command that the user runs while working with Fable 5.2.